# Parts A, B and C of the binder-gauntlet skill compared

The binder-gauntlet skill in Anthropic's anthropics/life-sciences repository treats a structure predictor's interface confidence as only the standard first filter for designed binders. Its three parts provide the rest of the computational diligence that protein-engineering or pharma teams expect.

| | Part A | Part B | Part C |
|---|---|---|---|
| Purpose | Evidence that the binding claim survives checks the design loop did not optimise against, with controls | Developability profile of each design | Honest dossier stating what was not checked |
| Cost | About 180 complex predictions for check A1 (re-prediction) on 30 designs × 2 predictors × 3 seeds, plus monomer refolds and controls; A6–A9 on 10 leads roughly doubles that | CPU-minutes | Written up from the results |

Part A's cost is estimated by timing one complex prediction per predictor and multiplying. Because the skill is tool-agnostic as well as target-agnostic, it uses whichever predictors and utilities are installed, while still naming common open tools and literature thresholds.

Part B has a bundled tool for its sequence-level table. The script `scripts/sequence_profile.py` depends on the standard library only and accepts a FASTA file or `--seq`. Each design gets one row, in CSV or `--json` form. The table reports cysteines, liability motifs and where they sit, candidate protease sites, hydrophobic and charged windows, size, GRAVY, A280 measurability, and pI with net charge.

Claude is told to run the script on each round's shortlist rather than work out the motif rules again. The first time it is used in a new environment, this command should finish with "self-test passed":

```bash
python3 "${CLAUDE_SKILL_DIR}/scripts/sequence_profile.py" --self-test
```